Full Lambda handlers are not written in one pass by the Long-Horizon Coding Agent Demo's agent. It first produces the CDK infrastructure together with stub versions of the handlers and commits and pushes that work. It then waits until the CI/CD deployment has happened, and only afterwards implements the complete handlers. In `prompts/BUILD_PLAN_TEMPLATE.md` of anthropics/riv2025-long-horizon-coding-agent-demo, a repository that is archived and no longer maintained, the step ending in the push is Phase 2a and the step after deployment is Phase 2b.